# Email thread: two buckets with fixed role names

*Both buckets are Amazon S3 customer-owned storage for Enterprise Frontier Safeguards (EFS, beta) on Claude Platform.*

**From Idris:** Bucket A has been in use for a workspace's Sealed Safety Data, and we now want Transcripts and Safety Cases in it. Bucket B is new, and **Test setup** fails with "Anthropic could not assume the verify role", plus messages that a role "must have the setup template's trust policy". Both have roles named like `anthropic-efs-ingest`. Did I build B wrong?

**From Lena:** Not necessarily, since that failure can show up for a bucket and roles created exactly as described. Two things matter first: whether the role names are fixed and whether the bucket ever passed. B has fixed names and never passed, so it came from an earlier setup file. Anthropic doesn't accept a new bucket like that, and changing the roles won't get it through. Delete its storage destination and restart **Connect storage** in the Claude Console with a new bucket name and the dialog's file or values. In Terraform, use a new folder and don't apply in the earlier one.

**From Idris:** And cleanup?

**From Lena:** Remove the earlier roles only if no other bucket uses them, so check A first. Then the unused bucket can be deleted.

**From Idris:** Can A take Transcripts?

**From Lena:** No. That needs role names starting with `anthropic-efs-<RoleDigest>-`. Change to a new bucket and select it under both **Sealed Safety Data storage** and **Safety Case and Transcript storage**. On save, Anthropic checks that the bucket is set up for Transcripts and Safety Cases, and a refusal stops the whole save. If the second setting isn't on the Data retention page with the **Enterprise Frontier Safeguards** card selected, contact our Anthropic account team.